"Unreal Versioning and Compatibility", the Unreal Meeting SDK versioning reference in the partner-built Zoom plugin for Claude, compared the Unreal wrapper package with other Zoom Meeting SDK packages. It found that the Unreal wrapper package version, observed as `v6.1.5.43366`, was behind the current mobile and desktop package streams. The finding was limited to the reference's workspace snapshot and appears among its "Contradiction/Drift Notes" in the anthropics/knowledge-work-plugins repository.